A backend that calls Zoom's API through Server-to-Server OAuth needs somewhere to keep its access token and a way to get a new one when the old one lapses. One worked pattern caches the token in Redis and refreshes it automatically through middleware, and it calls itself production-ready. That pattern ships in the oauth skill of the partner-built Zoom plugin for Claude, in Anthropic's GitHub repository knowledge-work-plugins, under the title "S2S OAuth with Redis Caching (Production Pattern)".